**How to proceed after Claude Code's privacy mod refuses a call**

The model in Claude Code sees the signed-in account's email address in its context, where it identifies the user, and sees git's address in tool output. The privacy mod keeps either from going out as a client's identity. (It also says who reads the account's address, through `$.session.identity()`.)

**Find the word that declares who is calling.** One kind is a User-Agent. That covers `User-Agent`, `user_agent`, `--user-agent`, `-UserAgent`, a prefix of those flags and `UA=`, along with `curl -A`, `wget -U` and `-User`. The last applies to PowerShell's web commands and Windows PowerShell's `curl` and `wget` aliases of them, and it counts when typed with an en dash, em dash or horizontal bar.

**Find the address.** The account's address counts with a word anywhere in the text. It need not be written out, because the `COMPUTED_ADDRESS` expressions count as the address when such a word is on their own line. They are `$GIT_AUTHOR_EMAIL`, `$GIT_COMMITTER_EMAIL`, the cloud-session variable names `CLAUDE_CODE_USER_EMAIL` and `CCR_SESSION_ACCOUNT_EMAIL`, and `git config user.email` in its usual spellings unless it is given a value to set.

**Don't wait for a prompt.** None is raised in any permission mode, and a saved allow rule or auto mode's classifier will not clear the refusal.

**Choose a way forward.** The mod's `REFUSAL` text tells the model to use a generic client name, and to ask the person if a site needs a real contact. A person who wants the address sent has two routes:

- Set it themselves in an environment variable that the script reads.
- Run the command themselves with `!`, which calls the shell tool with no permission check.